Lukka Prediction Markets Data MCP is a connector listed in the Claude marketplace. It brings prediction market intelligence to Claude and normalizes that data across several venues, among them Kalshi and Polymarket. The connector's listing names five areas of coverage: market discovery, classification, pricing, open interest and volume.